# Decision guide: someone else takes a turn in a Claude conversation

A long conversation may pass through several hands. The full history keeps going out, and what happens to the thinking blocks (Claude's earlier reasoning, governed by preserved thinking) depends on who handles the turn.

**Did a fallback model step in after a refusal?** It answers without the refusing model's thinking, which none of the permitted fallback models can read. On the next request to the model you originally asked for, both models' thinking is readable.

**Did a non-Anthropic model answer?** Put its turn last in the history, expressed as `text` and `tool_use` content. Claude's prior blocks remain valid.

**Is the turn going to Claude Opus 5?** It can use its own blocks and those of Claude Opus 4.8, Claude Sonnet 5, Claude Haiku 4.5, and earlier Opus, Sonnet, and Haiku models. Blocks from Claude Opus 5.5, for instance, are dropped for that request without an error.

**Is it going to Claude Fable 5 or Claude Mythos 5?** Their readable set is each other, Claude Mythos Preview, Claude Opus 5, and the earlier models just listed.

**Is a different account making the call?** Blocks from Claude Fable 5.2, Mythos 5.2, Opus 5.6, Sonnet 5.6, Sonnet 5.5, and Haiku 5.5 work only in the account that produced them or a linked one. In any other account they are dropped and not billed, and the drop doesn't fail the request. Two Google Cloud projects count as two accounts on Claude Models on Google Cloud (Google managed). Two AWS accounts count as two on Amazon Bedrock. The unit is the organization on the Claude API, Microsoft Foundry, Claude Platform on AWS, and Claude Models on Google Cloud (Anthropic managed).